**I've always heard that you steer Claude's adaptive thinking with the prompt. So a line like "keep your reasoning brief" works on every model, yes?**

No, three models are exceptions. With adaptive thinking, Claude decides for each request whether to reason and how much, and you steer that with your prompt and with effort. On Claude Haiku 5.5, Claude Sonnet 5.5, and Claude Fable 5.2, a prompt doesn't reliably reduce thinking, so lower the effort level instead. To confirm the change, compare `thinking_tokens` across a sample of real traffic before and after:

```json
{
  "usage": {
    "output_tokens": 505,
    "output_tokens_details": {
      "thinking_tokens": 163
    }
  }
}
```

Check answer quality as well, since asking for less thinking can lower quality on tasks that need the reasoning.